A diagnostic line for a Claude API call might show which request it was and what the rate limit headers said. In the Anthropic C# SDK, both pieces come from a raw response, meaning the result of `client.WithRawResponse.Messages.Create(...)`. Rate limit header names start with `anthropic-ratelimit-`, and the id is found in the `RequestID` property.

```csharp
// response comes from client.WithRawResponse.Messages.Create(...)
if (response.TryGetHeaderValues("anthropic-ratelimit-requests-remaining", out var remaining))
{
    Console.WriteLine(response.RequestID + ": " + string.Join(", ", remaining));
}
```